**Spending less on replays when hunting edits**

Replays against the Claude API cost money, so it helps to know where a harness rewrites earlier turns before sending any. Comparing each request body with the one before it, and reading the code that builds requests, gives that direction. The same two activities pin a break to a specific line after the API has identified what kind of edit occurred. For preserved thinking on models such as Claude Opus 5.5, the order of evidence places the API's diagnosis highest, the request-body diff second and the code third.